Topic adherence measures how well a Claude customer support chatbot stays on its subject. In Anthropic's example implementation the subject is car insurance, and the aim is for 95 percent of responses to be directly related either to car insurance or to the customer's specific query. It is one of the criteria for judging how successfully Claude performs its defined tasks, and it corresponds to the conversation management task of staying on topic and redirecting off-topic questions.